A local Claude Code session that is already running can pick up a new environment variable value after launch. This happens for values stored in user settings (`~/.claude/settings.json`) or in organization-deployed managed settings: they load at startup, then load again if a saved edit changes the merged set of variables. For a settings file handed over through `--settings`, the time of application is startup. In each case the variables live under the settings key named `env`.